**MCP servers with no login, behind a gateway that decrypts everything**

A car rental company runs its booking and vehicle MCP servers without any authentication, on the reasoning that only Claude reaches them. Now the team plans to send its Claude Enterprise MCP tunnel through a forward proxy that decrypts every connection.

This choice, inspecting all connections, is right only when the company trusts the forward proxy with both tunnel tokens, the setup token and the connect token. Without that trust, the team shouldn't use it. A holder of both tokens can impersonate `mcp-proxy`, the stack's own proxy, so the setup token gets revoked after setup.

Two pieces of work follow. The forward proxy needs WebSocket settings. And once the tunnel client's image trusts the proxy's certificate authority (CA), the proxy can send its own requests to the MCP servers. The open servers must change: the team requires OAuth on each one.